**Will the SaaS tools my team uses work with Managed Agents over MCP?**

*We live in Slack, Linear and Notion, and billing is on Stripe. I'm new to all this, so am I looking at a huge integration project?*

Probably not. The vast majority of public SaaS APIs either have a Model Context Protocol (MCP) server already or can be wrapped in one in an afternoon. GitHub, Slack, Linear, Stripe, Notion, Salesforce and Asana are all examples, and any of them is a good candidate for an MCP toolset, the Managed Agents feature that points an agent at an external MCP server. The condition is that the service is reachable over the public internet with a bearer token. A service that lives only inside your own network calls for a custom tool instead.